A number of days in a Schwab holding period signals a short-term lot, whereas a long-term lot arrives with a label. Unsigned parentheses around an amount signal a loss or negative figure, to be flagged as a loss. Text like `+$8.84(0.77%)`, a dollar amount followed by a percentage, is a day change, while ordinary amounts are numeric. Claude is to pass each of these along as given and explain its meaning, under the Claude for Financial Advisors plugin's rules for reading Schwab accounts.